At a news publisher, Claude searches the photo archive over an MCP tunnel in Claude Enterprise that uses the publisher's own server certificate. The team created a new signing authority last month. A developer grabs the most recent file, assuming that the running install matches it, and plans to have the older entry removed.

The newest certificate authority (CA) may be the wrong one. The file to fingerprint is the `ca.crt` of the CA that signed this install's deployed `tls.crt`, the server certificate in use. From the directory holding that `ca.crt`, on release 3.0.0 or later:

```bash
openssl x509 -in ca.crt -noout -fingerprint -sha256 | cut -d= -f2 | tr -d : | tr A-F a-f
```

If the older CA signed the deployed certificate, revoking it would make the install's requests fail immediately. Before 3.0.0, the developer asks the Anthropic account team for the fingerprint.